Last month Yuki, who manages plugins for a publishing house on Claude Enterprise, let a blocked proofreading plugin through. Editors started using it and the banner disappeared. Now its author has uploaded an update, and it shows **In review**. Yuki had thought the plugin was cleared for good.

An allow in Claude's skill and plugin security scanning covers one version. Once a version is allowed past the scan, members who have access can use it and the scan's banner goes away, which is what the editors saw. The next version is scanned again. The update can't be used until its scan passes or ends in a warning, and if it fails, someone with permission would need to allow that version, where its banner shows the option.